After an update, a backend developer at a media company finds every prompt refused with a message that begins `You are not signed in to your organization's gateway`. He is signed in to the organization, and the company reaches Amazon Bedrock through a proxy that uses its identity provider.

A missing redirect URI produces this symptom. When the Enterprise Admin Console's connection is an Amazon Bedrock proxy with identity provider sign-in and the sign-in flow isn't `broker`, the admin must register the terminal's redirect URI before developers use Claude Code 2.1.336 or later. Until then, developers signed in to the organization can't sign in to the proxy.

The admin adds the URI, which ends in `/gateway-sign-in/callback`, to the identity provider application registered for the same sign-in in Claude Desktop. Once it is registered, developers run `/login` in Claude Code.